**Q: What keys does a custom tool entry need in a Managed Agents `tools` list? And is there a different shape if I plan to run it asynchronously?**

One shape covers both. In Claude Managed Agents (beta, header `managed-agents-2026-04-01`), a custom tool is an object with `"type": "custom"`, a `name`, a `description` and an `input_schema`. The schema is a JSON object schema with `properties` and `required`. Here is an entry for the `tools` argument of `client.beta.agents.create` in the Python SDK:

```python
{
    "type": "custom",
    "name": "deploy",
    "description": "Deploy a Git branch to staging",
    "input_schema": {
        "type": "object",
        "properties": {
            "branch": {"type": "string", "description": "Branch name"},
        },
        "required": ["branch"],
    },
}
```

Async tools, which let your client run the tool in the background while it messages the agent, need no extra field. You turn them on when you create the session.